# Handoff memo: shipping offline access for our Sign in with Claude app

To: design, back end and support

We want a new ID token for a returning user without bouncing them through Claude again. Sign in with Claude provides this through a refresh token. Keep in mind that it is a Beta Service: behavior can change during the beta, and it might not be suitable for production use.

**Whoever administers the app.** Open the app's **Permissions** tab and switch on **Offline access**. This is one of two required settings.

**Back end, authorization request.** The other setting is in Step 1, the redirect that starts the sign-in. Add `offline_access` to `scope`, so that `openid email` becomes `openid email offline_access`.

**Design.** Expect the approval page on `auth.claude.com` to change once the scope ships. It will ask the user to let our app keep this access without signing in again. Check any onboarding copy that describes the page.

**Back end, callback.** Step 3 exchanges the authorization code for the ID token, and its response will now include a `refresh_token` too. Hold on to it while Step 4 validates the ID token. Step 5, which creates or links the account, writes the token next to the user's `sub` claim. If we already have a refresh token for that user, the new one takes its place.

**Support.** Each refresh token belongs to a sign-in connection. We can end that connection, and so can the user. When someone asks who controls the access they approved, the answer is that either side can end it.